A systems administrator named Tomasz spends his day in `vim` and `htop`, which take over the terminal window while they run. He wishes Claude Code drew itself that way and sent less output to his terminal each time the screen updates.

Claude Code's fullscreen rendering, a research preview, works on that principle. It draws the interface on the terminal's alternate screen buffer, the same mechanism that `vim` and `htop` use. It also renders only the messages that are visible at the moment. Together these choices reduce the amount of data sent to the terminal on each update.

Tomasz turns it on by running `/tui fullscreen` inside any Claude Code conversation. One consequence for him is that the conversation then lives in the alternate screen buffer instead of his terminal's scrollback.